Adding a server is a required step for any browser-only app that adopts signing in with Claude, a beta feature. It may seem avoidable, since browsers appear under **Public client** in the Claude Console. The obstacle is the token endpoint, which has no support for CORS. Once the server exists, pick the type meant for apps whose back end authenticates them with a client secret or a signed JWT: the confidential client.